To find out which members an organization-owned Plugin is meant for, an administrator of a Claude Enterprise organization reads that Plugin's installation settings. Anthropic's Plugins API returns them ordered by creation, newest at the top. The request needs the Plugin's ID, which begins with `plugin_`, placed in the path of `GET /v1/organizations/plugins/{plugin_id}/installation_settings`. This operation is called List Plugin Installation Settings. Claude Console organizations, and organizations that have HIPAA readiness enabled, cannot use it.